**Telling Claude about partial output before a job finishes**

Suppose a deployment started by an async tool call on Claude Platform is halfway done, and Claude should see the new log lines now. The application sends another `tool_result` block for the same `tool_use_id`, repeats the job ID, leaves out lines that it sent earlier, and says that work continues:

```json
{
  "type": "tool_result",
  "tool_use_id": "toolu_01",
  "content": "Job 7: still running. 3 of 6 servers updated so far.",
  "status": "running"
}
```

A result that follows the call's first one is a late result. A late result marked `running`, like this one, is a progress update.